**Q: I pasted my repo URL into Claude and it says it can't access that resource. The repo definitely exists. Did I break something?**

Probably not. That message appears when you pick, or paste the URL of, a private repository that Claude hasn't been given access to yet. The **Add content from GitHub** dialog reads: "Claude cannot access that resource. If you know that it exists, you may first need to grant or request access here."

Select the word **here** in that message. It's a link to the Claude GitHub App installation page on GitHub, where you can grant access yourself or request it. When access has been granted, go back to Claude and pick the repository a second time.